**`project_ids[]` and scheduled task runs**

`project_ids[]`, the filter for new-experience projects on the Claude Compliance API's remote session list (Claude Enterprise), returns scheduled task runs that happen inside the project conversation or a thread. Runs with a session of their own can appear too, if they started on or after November 24, 2026. So do most sessions moved in from a classic project. Both of those kinds retain their own `product_surface`, for example `cowork_remote`, or `null` for a run of a Claude Code scheduled task.